Charging each team for its own Claude Code usage through Claude apps gateway relies on an activated cost allocation tag, since AWS billing groups Amazon Bedrock spend by it. The tag names the team and must be attached to something that team's requests invoke. Whichever role signs the upstream's requests, either the gateway's principal or the role taken on through `assume_role`, needs permission to invoke `application-inference-profile/*` ARNs. The tagged resource is a Bedrock application inference profile, and one is created per team and model.